Two code paths were sketched for a grant-writing tool: one that asks Claude for a Word proposal, another that applies the nonprofit's own budget-narrative method. The developer assumed Anthropic's document helpers and home-grown ones needed separate wiring.

On the Claude API's Messages API, one mechanism covers both. Agent Skills are packages of instructions and resources that Claude uses when relevant, and a request enables them through `container.skills`. Each entry gives the Skill's `type` and its `skill_id`. For a pre-built Skill the `skill_id` is `pptx`, `xlsx`, `docx` or `pdf`, so the proposal uses `docx`. The budget method becomes a custom Skill, created and uploaded through the Skills API (`/v1/skills` endpoints) and then listed in `container.skills` in just the same way. The request also has to include the code execution tool, since Skills run in its container.